**I wrote my eval suite for Claude Code a while back and nearly everything passes. Am I done with it?**

No. Evals are test tasks with checks that show whether the agent still works to the same standard, and Claude Academy's AI-native SDLC playbook says to treat them as a live suite. As models improve, cases that once discriminated between good and bad runs stop doing so. A high pass rate can therefore mean that the old cases have become too easy to reveal anything. Keep adding new cases, and draw them from what your ongoing monitoring turns up.